**Briefing: GET endpoints for queues, events and runs in the Claude API beta**

Several `GET` endpoints in the Claude API beta report on activity in environments, sessions and deployments. Names in braces are placeholders for object IDs.

*Environment work queue.* The endpoint named Get Queue Statistics returns statistics about the work queue for one environment, identified by `{environment_id}`.

```
GET /v1/environments/{environment_id}/work/stats
```

*Events of a session.* List Events and Stream Events read a session's events. The list path also accepts `POST`, which is the Send Events operation.

```
GET /v1/sessions/{session_id}/events
GET /v1/sessions/{session_id}/events/stream
```

*Events of a session thread.* A thread is nested under a session, so its event endpoints need both a session ID and a thread ID. The first line below lists the thread's events and the second streams them.

```
GET /v1/sessions/{session_id}/threads/{thread_id}/events
GET /v1/sessions/{session_id}/threads/{thread_id}/stream
```

The two streaming paths are built differently. At session level the path finishes with `/events/stream`, while at thread level `/stream` follows the thread ID directly, with no `events` segment before it.

*Deployment runs.* Runs are read from a top-level path of their own, `/v1/deployment_runs`, which is spelled with an underscore. List Deployment Runs takes no ID in its path, and Get Deployment Run takes a `{deployment_run_id}`.

```
GET /v1/deployment_runs
GET /v1/deployment_runs/{deployment_run_id}
```